**Refusing Claude Code sessions whose repository settings violate the guard**

Out of the box, a Claude Code self-hosted runner that finds a violation in a repository's committed settings only records it in the log and starts the session anyway; that is `warn` mode. A production deployment should reject such sessions, which `enforce` mode does, while `off` skips scanning altogether. Setting `--trust-workspace` has no bearing on whether the scan happens. The mode is selected with the `--confine-repo-settings` flag, available in the self-hosted environments public beta for Team and Enterprise plans.